A climbing gear manufacturer wants a fill-in template for the day its engineers have tried the recommended repair and Claude still can't use the product spec tool.

The tool is a Model Context Protocol (MCP) server reached through an MCP tunnel in Claude Enterprise. Problems that a fix didn't solve go to the company's Anthropic account team. The template opens with one step that comes before sending anything: review the log lines, because logs can hold sensitive data.

The fields that follow are the tunnel ID and domain, the time of the failure, the reviewed log lines, and the output of the tunnel client's `doctor` command. On Helm, the command looks like this, with a pod's name in place of `<pod>`:

```bash
kubectl -n mcp-tunnel exec <pod> -c tunnel-client -- \
  /tunnel-client doctor --config /etc/tunnel-client/config/tunnel-client-config.yaml
```

An install with another install name uses that name in place of `mcp-tunnel`.